Claude Desktop on 3P sometimes skips model discovery at launch even though nobody switched it off. This happens when the app uses a gateway or the Claude API (also on AWS or Google Cloud) and the administrator has set `inferenceModels` without tier aliases such as `sonnet`, as in this list:

```json
["claude-sonnet-5", "claude-opus-4-8"]
```

The skip is part of how the app behaves when the `modelDiscoveryEnabled` key is left unset.